**Q: I set `CLAUDE_CODE_SKIP_FAST_MODE_NETWORK_ERRORS=1`, which I understood fixes fast mode behind gateways, but Claude Code still says "Fast mode has been disabled by your organization." What did I miss?**

That's the wrong variable for this message. When the organization does have fast mode enabled, the message has two gateway causes: authenticating with `ANTHROPIC_AUTH_TOKEN` alone (no claude.ai login, API key, or cached successful check), or a proxy that intercepts the fast mode availability check and answers with its own page. The network-errors variable applies to neither. Use the one that skips the check entirely:

```bash
export CLAUDE_CODE_SKIP_FAST_MODE_ORG_CHECK=1
```

It affects only the client-side check, so if the organization really has disabled fast mode and the API rejects the request, Claude Code retries at standard speed and turns fast mode off.